**How Claude Code sessions message each other**

When a user has several Claude Code sessions open, whether on one computer or spread over several of their machines, those sessions can talk to one another. Version 2.1.224 introduced this for macOS and Linux. Two names are involved: finding the other sessions is the job of `ListAgents`, and the messages themselves are sent with cross-session `SendMessage`.